**If I silence the type error on an unreleased parameter, where in the HTTP request does it land?**

*Trying out an option that the Anthropic TypeScript SDK's types don't list yet.*

Usually in the query of a `GET` request or the body of a `POST` request. The library doesn't validate at runtime that a request matches its type, so the compiler is the obstacle, and a `// @ts-expect-error` comment directly above the parameter clears it:

```typescript
client.messages.create({
  // ...
  // @ts-expect-error baz is not yet public
  baz: "undocumented option"
});
```

Two cases send it nowhere: `DELETE` requests, and calls with no query or body parameters of their own, such as `client.messages.batches.retrieve()`. The SDK drops the parameter silently there, and you need the `query` or `body` request option instead.